Fetching a webhook with `GET /v1/webhooks/{id}` on Claude Platform on AWS will not bring back its signing secret. The call yields metadata only, since the platform treats webhook signing secrets as write-only values. In AWS IAM, this metadata lookup corresponds to the `GetWebhook` action in the `aws-external-anthropic` namespace, so granting that action does not disclose the secret.